**`MessageCreateParams` for a streaming request**

A `MessageCreateParams` object describes what to send to the Claude API, and `client.messages().createStreaming(params)` in the Anthropic Java SDK takes one as its argument. The builder sets the model with `model`, the token limit with `maxTokens` and the prompt with `addUserMessage`, then finishes with `build()`. In the example, `maxTokens` receives a `long` literal, which is why the number ends in `L`.

```java
MessageCreateParams params = MessageCreateParams.builder()
    .model("claude-opus-5-6")
    .maxTokens(64000L)
    .addUserMessage("Write a haiku")
    .build();
```

The resulting `params` value is then passed to `createStreaming`.